**Writing the error handler for workspace rate limit updates. Which status codes should make me fix the payload, and which the IDs?**

The Set Workspace Rate Limits endpoint of the Rate Limits API returns 400 for an invalid request. It checks the whole request before changing anything, so one bad entry in the `limits` array fails the call and leaves every limit as it was. A 400 also comes back when the workspace is archived, so don't assume the body is at fault.

A 404 points at the identifiers in the path. Either the workspace wasn't found, or `rate_limit_id` names a group that the workspace can't use. Listing the workspace's limits with `include_inherited=true` returns the groups you can set limits for. The endpoint is not available on Claude Platform on AWS.